Ninety seconds was the default threshold for Claude Code's streaming idle watchdog in version 2.1.84, released March 26, 2026. That release also made the threshold configurable, so a user who wanted a different idle limit for streaming could set one through the environment. The variable that controls it is `CLAUDE_STREAM_IDLE_TIMEOUT_MS`.